The `client_assertion` parameter in Claude Platform OAuth (beta) carries a client assertion: a short-lived JWT that authenticates your OAuth app. Your identity provider, a service in your own infrastructure, signs it, and your back end sends it in the request body along with `client_id` and `client_assertion_type`. The pushed authorization request (PAR), token, and revocation endpoints check it under JWT client authentication (RFC 7523), using a variation of the `private_key_jwt` method. A confidential client can send `client_secret` in place of `client_assertion_type` and `client_assertion`.